A former teacher has just joined a community foundation as a program officer and is handed a pile of applicants' financial statements to check before any money goes out. She has no accounting background and wonders whether her position is unusual. The task is called financial due diligence, which in philanthropy means reviewing nonprofit finances before awarding grants. According to the Patrick J. McGovern Foundation's Claude Enterprise case study, her situation is common: many organizations rely on staff without specialized financial training to analyze complex documents that arrive in various formats. The case study says the step lacks standardization across the industry, and that the result is time-consuming manual work and potential errors. This is the problem that the foundation's Grant Guardian tool, built with Claude, set out to address.